**How Managed Agents, the Messages API, and Anthropic SDKs export traces**

Claude Managed Agents, the Messages API, and Anthropic SDKs can all send OpenTelemetry traces, but their setup differs. Managed Agents and the Messages API need a destination configured in the Claude Console. Anthropic SDKs export traces automatically. Anthropic described this split on October 14, 2026, when it announced OpenTelemetry traces on the Claude Platform in public beta.